Which of two chores should a planetarium's developer automate first? One is switching dome projections on cue while a presenter speaks. The other is clicking through every menu of the show-editing software after each update to confirm that nothing broke.

The second chore suits Claude's computer use tool, through which Claude views screenshots and drives the mouse and keyboard of a desktop that the developer's application controls. The deciding factor is latency. Computer use might be too slow next to a person doing the same thing at the same computer, so a live cue could arrive late. The recommended focus is work where speed isn't critical, done in a trusted environment. Automated software testing is one such job and background information gathering is another. The developer runs the menu check on the planetarium's own test machine and leaves the live cues with the presenter.